**Q: If a plant's system has no vendor connector, does Claude just tell us to go look for a community MCP server ourselves?**

No. The custom-connector skill in the Claude for Manufacturing plugin works down a seven-tier access ladder, and Tier 2 is a community or third-party MCP server. Its instruction to Claude is "Search for it; do not tell the customer to." Claude queries the public MCP registries and the vendor's community with whatever tools the session has, then reports the hits, each marked as community and unverified. When the session has no search tool, Claude reports the rung as not checked, gives that as the reason, and moves on to the next rung in the same turn.